**`prefix_binding_mismatch` and what a clean run shows**

A `prefix_binding_mismatch` entry in a Claude API response's `input_transformations` marks a thinking block whose preceding content changed. A preserved-thinking test run is clean when it has no such entry and no error. That result establishes only that the blocks checked, in the sessions you ran, are valid. It proves nothing when:

- the session contained no thinking blocks
- your code removes all thinking
- the model lacks preserved thinking (`claude-sonnet-5-6` is one that has it)
- the `thinking-binding-controls-2026-08-01` beta header was missing and the model might let failing blocks through without an error